A 700-token system prompt can be cached on Claude Haiku 5.5, whereas a 400-token one cannot. The same holds on Claude Sonnet 5.5 and 5.6, Claude Opus 5, 5.5 and 5.6, Claude Mythos 5, 5.1 and 5.2, and Claude Fable 5, 5.1 and 5.2. On the Claude API, each of these models needs 512 tokens before prompt caching stores anything, a threshold called the minimum cacheable prompt length. Claude Sonnet 5 is not in this group.